**Q: I already have a skill on the Claude API and I've changed its files. Is there a call for publishing the updated files as a new version of that same skill?**

Yes, the method is Create Skill Version, one of the beta methods of the Claude API. It creates a new version of a skill that already exists. You call it with an HTTP POST to a path that contains the skill's ID:

```
POST /v1/skills/{skill_id}/versions
```

Replace `{skill_id}` with the unique identifier of the skill you are updating. On Anthropic's API host, the full URL is `https://api.anthropic.com/v1/skills/$SKILL_ID/versions`. The skill's files travel in the request body as form-data under `files[]`, and a successful call returns a `BetaSkillVersion` object.